# Design note: a session launcher on Claude Agent SDK for TypeScript 0.3.349 or later

Our launcher starts Claude Code processes through `query()`, `startup()` and `prewarm()`. These design rules follow from changes in versions 0.3.347 and 0.3.349.

**Finish the options before the call.** Version 0.3.349 made all three functions copy the options a session is sent, including `mcpServers`, `agents`, settings and tool lists. Editing those objects afterwards sends nothing to the session.

**Let early cancellation fall through.** With `options.abortController` already aborted, `query()` starts no Claude Code process and fails with the usual `AbortError`; this also dates from 0.3.349. That release further made a session refused by the SDK, for instance because Claude Code is too old, stop its process at once on macOS and Linux and abort `SpawnOptions.signal`.

**Terminate every output line.** We supply a custom `spawnClaudeCodeProcess`. Version 0.3.347 made the SDK ignore a final line of Claude Code's output that lacks a newline, so our wrapper must end each line with one.

**Expect the prompt first.** Once a `prewarm()` session is claimed, messages from other sessions are delivered after its first turn begins. Version 0.3.347 stopped delivering them ahead of the prompt.

**Opt in to outside messages deliberately.** A session with `CLAUDE_CONFIG_DIR` set and `settingSources` lacking `'user'` refuses messages from another config directory's sessions, a rule added in 0.3.349. Putting `crossSessionInbound: 'accept'` in `settings` lifts the refusal.